# How Claude Code behaves when remote managed settings fail to load

Server-managed settings are an organization's Claude Code settings, kept on a server by an administrator and fetched by Claude Code for eligible sessions. When an eligible session cannot fetch them, or cannot apply what the server sent back, Claude Code shows the warning "Remote managed settings failed to load". It appears in interactive sessions and in the Code tab of Claude Desktop.

The warning line carries two pieces of information. The first is a cause in parentheses that names what failed. Examples are `network error`, `request timed out` and `authentication rejected (401)`.

The second piece tells you which policy the session is running on, and it depends on whether a usable cache exists:

| Wording in the line | Situation | What the session runs on |
| :- | :- | :- |
| `using cached policy` | An earlier fetch succeeded and its settings are cached | The cached policy, except the withheld environment variables |
| `no remote policy applied` | There are no cached settings to apply | No server-managed settings at all |

A machine can have nothing to apply because it has never fetched the settings, or because its last fetch happened more than 24 hours ago. A laptop that fetched successfully three days ago and now hits `network error` therefore reports `no remote policy applied`, not `using cached policy`.

In both cases the session still runs. The visible warning is also version-dependent: before v2.1.248, Claude Code recorded a failed settings fetch only in the debug log.